**Running `npm ci` in a project that installs Claude Code or the Agent SDK**

A project that installs Claude Code or the Agent SDK needs `npm ci`, and updates to that package, to run outside the sandbox on macOS and Linux. The reason is a change released on December 11, 2026: from Claude Code 2.1.346, Claude Code's own program is held read-only for those two platforms by the Claude Code sandbox.